**Q: Beyond saving time, did the Claude-built dashboard change how the International Rescue Committee's health team plans its work?**

It widened the evidence the team plans from. Teams at the International Rescue Committee (IRC) previously worked from two or three indicators, while strategic planning for the health team in the Claude Enterprise pilot is now informed by all core indicators. Kristy Crabtree, the IRC's global lead of technology for programs, said the change came fast: "We saw really quickly, even in their first data review meeting, how health care workers went pretty immediately into, 'how can we think about this strategically'."